Doubling a token limit that never triggered cannot account for a lower score. In Anthropic's internal repository-task runs, the solve rate went from 75.6% with turns limited to 64,000 tokens to 68.9% with turns limited to 128,000, yet no attempt was cut off under either limit, and each figure is one run. Under the tighter 16,384-token limit the rate averaged 57.6% across two runs. The model was Claude Opus 5.5 at `medium` effort, its default, and the limit being varied was the output cap.